**Briefing: Carta Healthcare and Claude**

**The company.** Carta Healthcare is a medium-sized healthcare company located in North America. It builds on the Claude Platform, with AWS as its partner. The idea behind it came from Stanford Children's Hospital, where slow, manual data collection was holding back progress.

**The work.** Carta's field is clinical data abstraction, the extraction from medical records of the answers that clinical registries need. Its method, which it names "hybrid intelligence," combines AI with clinical expertise with the aim of doing that work faster, at higher quality and at lower cost. Claude powers its Lighthouse platform.

**Why Claude.** Carta handles protected health information, and security was the deciding factor when it selected a model. Claude was available in Amazon Bedrock, which supplied the confidence Carta needed: data privacy protections, plus assurance that customer data would not be used for model training.

**Results reported in Anthropic's case study.**

- Abstraction time is reduced by up to 66%, with data quality improving.
- Cost savings on abstraction work are given as "+50%."
- Clinically complex questions that were previously impossible to automate can be processed.
- Inter-rater Reliability (IRR) scores reach 98-99%, which the case study calls the healthcare industry's gold standard for data quality.

**Effect on the business.** The case study states that choosing Claude as the core LLM fundamentally changed Carta's business model, by automating the cognitive work of abstracting unstructured clinical data. Andrew Crowder, Vice President of Engineering and CISO, said the change turned Carta's clinicians "from manual data hunters into high-value validators." By Carta's own report, customer retention is 100%, and 90% of customers also expand their engagement over time.